A housing reporter is looking for a case where trimming state rules was credited with making homes cheaper to buy. Virginia provides one, as reported in Anthropic's November 2025 article on YC startups building with Claude Code. The article says that AI-powered regulatory analysis by Vulcan Technologies, a YC S25 startup, helped reduce the average price of a new home in Virginia by $24,000, saving Virginians over a billion dollars annually. The analysis did this by identifying redundant and duplicative regulatory requirements. The article describes Virginia's code as one of the most nuanced and complex in the U.S., the result of regulatory buildup over 400+ years. In her story, the reporter would attribute both figures to Anthropic's article and keep the word "helped."